# Questions to settle before generating a Claude API credential

**What is a Developer API key?**
It is a secret that lets your code call Claude through the Claude API. You create it in the Claude Console, the web interface at platform.claude.com, and you place it in an environment variable named `ANTHROPIC_API_KEY`.

**I have seen Admin API keys mentioned too. Are they interchangeable with Developer API keys?**
No. Claude Platform offers two kinds of API key, and each has its own job. The Developer API key calls Claude. The Admin API key manages an organization. An application that sends requests to Claude needs the Developer kind.

**Does every integration have to hold a key?**
It does not. Some authentication methods for Claude use no key at all, so compare the available methods first. You may find that your integration never needs one.

**My company uses Claude through a cloud platform. Do I still go to the Claude Console for a key?**
The Console procedure for creating a Developer API key is meant for the Claude API. When you reach Claude through a cloud platform, use the authentication steps of that platform instead.

**How do these answers fit together?**
Work through them in this order:

1. Identify how you reach Claude. A cloud platform means following that platform's own authentication steps.
2. For the Claude API, check whether a method without a key suits you.
3. If you want a key, match it to the task: a Developer API key for calling Claude, an Admin API key for managing the organization.
4. For calling Claude, create the Developer API key in the Console and set it in `ANTHROPIC_API_KEY`.